`isTokenValid()` is the bearer-token check in the example Express MCP server (TypeScript) for lazy authentication, the pattern in which a Claude connector requests OAuth sign-in only when a protected tool is called. The example ships it as a stub. A real version should refuse any token issued for another service and return `false` for every token that fails verification. It runs on every `POST /mcp` request:

```ts
const token = extractBearer(req);
const authed = await isTokenValid(token);
```

An error thrown here makes the example answer `500`, even for public tools, and Claude begins sign-in only when it receives a `401`.